**Q: I'd assumed Brex mostly served startups, so enterprise security wouldn't weigh much on where it runs Claude. Is that fair?**

Anthropic's customer case study on Brex treats enterprise security as a key consideration. At the time of the study, Brex had grown its enterprise revenue 80% in the past year and was serving over 200 public companies. The study cites those numbers to explain why it mattered that the Amazon Web Services (AWS) environment aligns with Brex's enterprise security requirements. Brex deploys Claude in Amazon Bedrock, within the AWS environment where it already hosts its services and databases.